The skill orla-recipe-bills-due, part of the Orla Finance Ai Recipes plugin on the Claude marketplace, covers bills due this week and what can wait. It identifies which supplier bills to pay now, measured against the cash on hand and a minimum balance that the person sets. It also shows which bills can wait and what waiting costs according to the data.